**What comes back from `agents.create`?**

*Wiring Claude Managed Agents into a Python service. Which arguments define the agent, and what can I record from the response?*

An agent definition uses `name`, `model`, `system` (the system prompt) and `tools` (what the agent may use). The returned object has an `id` and also a `version`:

```python
from anthropic import Anthropic

client = Anthropic()

agent = client.beta.agents.create(
    name="Script Writer",
    model="claude-opus-5-6",
    system="You write clean, well-documented code.",
    tools=[{"type": "agent_toolset_20260401"}],
)

print(f"Agent ID: {agent.id}, version: {agent.version}")
```

`claude-opus-5-6` is one of the models that this beta feature supports. The `agent_toolset_20260401` entry enables the prebuilt tools, and an agent should be given only the ones it needs. You pass `agent.id` later when creating a session.